`.appAttest(clientID:)` is where an iOS or macOS app supplies the client ID of its App Attest app integration, the app's registration in the Claude Console. The ID has the form `clid_...`, and it can be copied from the integration's **Overview** tab once the integration has been created. Apps use App Attest through the Claude for Foundation Models Swift package, which is in beta, so its APIs might change.